**Worked example: weather and time with a batch tool available (Python SDK, claude-sonnet-5-5)**

A batch tool is an optional meta-tool whose only job is to wrap several invocations of your other tools, which your code unpacks and runs. The Claude Cookbook notebook "Encouraging parallel tool calls with a batch tool" (March 5, 2025) offered `claude-sonnet-5-5` three tools (`get_weather`, `get_time` and `batch_tool`) and asked, "What's the weather and time in San Francisco?" In the recorded run the model skipped `batch_tool` and called the other two directly in one turn.

Dispatch goes through two helpers, where `get_weather` and `get_time` are stub functions that return fixed strings:

```python
import json

def process_tool_call(tool_name, tool_input):
    if tool_name == "get_weather":
        return get_weather(tool_input["location"])
    elif tool_name == "get_time":
        return get_time(tool_input["location"])
    else:
        raise ValueError(f"Unexpected tool name: {tool_name}")

def process_tool_with_maybe_batch(tool_name, tool_input):
    if tool_name == "batch_tool":
        results = []
        for invocation in tool_input["invocations"]:
            results.append(
                process_tool_call(invocation["name"], json.loads(invocation["arguments"]))
            )
        return "\n".join(results)
    else:
        return process_tool_call(tool_name, tool_input)
```

The client then answers the turn held in `response`, using the history list `MESSAGES`:

```python
tool_calls = [block for block in response.content if block.type == "tool_use"]
MESSAGES.append({"role": "assistant", "content": response.content})
MESSAGES.append(
    {
        "role": "user",
        "content": [
            {
                "type": "tool_result",
                "tool_use_id": tool_call.id,
                "content": process_tool_with_maybe_batch(tool_call.name, tool_call.input),
            }
            for tool_call in tool_calls
        ],
    }
)
```

The first line picks out every `tool_use` block, two in this run, and would work the same way with only one. Because each result's content comes from `process_tool_with_maybe_batch`, the code would need no change had the model sent a single `batch_tool` call instead.

The updated `MESSAGES` went out in a new `client.messages.create` request. With both results delivered in one user message, `claude-sonnet-5-5` needed just one follow-up and replied: "In San Francisco, CA, it's 12:32 PM, and the weather is sunny and 72°F."